The designer of a chess-coaching site mocks up a box labelled "what the coach is pondering", meant to fill with words before each move suggestion. The engineer opts in to previews on Claude Managed Agents and finds the box never receives any text.

Event deltas (beta, header `managed-agents-2026-04-01`) treat the two previewable types differently. For `agent.message`, an `event_start` is followed by `event_delta` events holding fragments of the reply. For `agent.thinking`, only the `event_start` is emitted, as a signal that a thinking block has started, and no `event_delta` events follow. Waiting for the buffered `agent.thinking` event does not help, because it is a progress signal and carries no thinking content.

The workable design is an indicator such as "Coach is thinking", switched on when `event_start` arrives with `event.type` equal to `agent.thinking`. Live words are available only for the move suggestion itself, through `agent.message` deltas.